`keybindingFlavor`, a Claude Code setting, no longer has any effect as of version 2.1.261. That release changed the prompt's word-editing keys to match Bash. Ctrl+W deletes back to whitespace, Alt+F and Alt+D stop at the end of a word, and punctuation separates words.